**Skipping the startup connection warm-up in Claude Code**

Claude Code performs a connection warm-up when it starts. A way to skip that step came on October 5, 2026, with version 2.1.290, which extended an existing variable rather than adding a new one. From that release, the warm-up was among the things turned off by `CLAUDE_CODE_DISABLE_NONESSENTIAL_TRAFFIC`, on top of its earlier effects.